**Q: Need a spreadsheet of everyone in our Claude org and what seat they have. Any way besides copying the screen?**

Export it as a CSV. On Claude Team and Enterprise plans, Admins and above can open the Members section of organization settings and click "Export CSV" at the top. The file downloads to your device.

It covers your current member list, with details such as each person's name, email address, role and seat type. That makes it useful for auditing who belongs to the organization, reconciling seat usage, or keeping a record of your team outside Claude. If your role is below Admin, ask an Admin, Owner or Primary Owner to run the export.